Gareth is adding small pictures to the server list in his desktop Model Context Protocol (MCP) client. His first version loads whatever address a server supplies and renders the file directly.

That address is the `src` field of the `Icon` type in the MCP 2026-07-28 schema. It is a standard URI pointing to an icon resource, and it may be an HTTP/HTTPS URL or a `data:` URI with Base64-encoded image data, so his loader should handle both forms.

Two warnings apply to consumers such as his client. They SHOULD take steps to ensure that URLs serving icons are from the same domain as the client/server or from a trusted domain. They SHOULD also take appropriate precautions when consuming SVGs, because SVGs can contain executable JavaScript. Gareth adds a domain check before fetching and stops rendering SVG files unguarded.